A self-hosted Claude Managed Agents server can be running without streaming even though nobody turned it off. With the `gateway` provider, which sends model calls to a model gateway, the default for `inference.gateway.streaming` is off in two formats: `bedrock-invoke` and `vertex-raw-predict`. Check the format before troubleshooting failed long replies, because the fix depends on whether replies stream.